# Decision guide: how much of Claude Code's work do you want to see?

Claude Code 2.1.269 (September 11, 2026) touched four features that show different amounts of detail. Choose by the question being asked.

**"I want less on screen."**
Use `/focus`. It gives a view that holds just your prompt, a one-line summary of the work, and the response. The release added a spinner tip that suggested this command.

**"Which files did that shell command change?"**
Look to the `bashEditDiffEnabled` setting. Version 2.1.269 put a diff of the changed files into the Bash tool result. The diff applied when the Bash tool handles file edits.

**"What are the sub-agents doing?"**
In the VS Code extension there are two choices from this release. The agent map opened from a footer pill labeled "N agents" and offered a card for each of the session's sub-agents, a Stop agent control, and transcripts that could be read but not edited. Focus view gained live progress rows for running subagents beneath the tool-call groups. Pick the map to stop an agent or read its transcript, and the rows to follow progress.

**"Which repository does this activity belong to?"**
That is a telemetry question. `OTEL_METRICS_INCLUDE_REPOSITORY` was added so that OpenTelemetry metrics and events carry `vcs.*` repository attributes. For `vcs.ref.head.*` attributes on commit events, `OTEL_LOG_TOOL_DETAILS` was needed too.

| Need | Feature | Where |
|---|---|---|
| Minimal view | `/focus` | Slash command |
| File diffs from Bash | `bashEditDiffEnabled` | Setting |
| Sub-agent detail | Agent map, progress rows | VS Code extension |
| Repository tags | `OTEL_METRICS_INCLUDE_REPOSITORY` | Environment variable |